The basics of using BioRender with Claude are short: an active BioRender account, a login with BioRender credentials, and in some workplaces an admin who turns BioRender on first. Questions that go beyond these basics, whether about access to the connector or about how it works technically, are covered in a resource from BioRender, namely BioRender's MCP Server Documentation.